**Filling in a feature matrix. For turning off Claude's thinking: release status, platforms, ZDR?**

The status is stable, and it is stable on each of these seven platforms:

- Claude API
- Amazon Bedrock
- Amazon Bedrock (bedrock-runtime)
- Claude Platform on AWS
- Claude Models on Google Cloud (Anthropic managed)
- Claude Models on Google Cloud (Google managed)
- Microsoft Foundry

In the ZDR (zero data retention) column, enter "eligible", with a footnote that restrictions apply to Covered Models. One more note is the same on every platform: Claude Sonnet 5.5 takes `between_tools`, Claude Haiku 5.5 and Claude Opus 5 take `disabled`, and all three do so at `high` effort or lower.